Last week's draft quizzes have vanished, or so it looks to the teachers who use a language-learning app's content agent. The app's team had just returned self-hosted Claude Managed Agents on Docker Compose from a newer release to 0.16.x, and now `/workspace`, the directory that holds a session's files, lacks everything that the sessions had built up.

The drafts are not lost. On Docker Compose, a session's files are kept in a session volume, and releases 0.16.x and earlier don't mount those volumes, so the agent can't see the earlier files. The volumes themselves are still on disk. To get the quizzes back, the team copies the files out of the volumes.

This recovery route exists only on Docker Compose. For any rollback to 0.16.x or earlier, copying needed files before the old release starts is the step to take in advance.